**Q: What exactly gets checked before the litigation-legal plugin's demand-draft skill writes a single line of the letter?**

Seven items, which together form the pre-draft gate of the demand-draft skill in the claude-for-legal litigation-legal plugin:

1. Privilege filter
2. Admission risk
3. Accord-and-satisfaction
4. FRE 408 posture, FRE 408 being the settlement-communication rule in federal forums
5. Waiver scan
6. Tone
7. Factual accuracy

The skill's workflow tells Claude not to proceed to drafting until each of these has been engaged. Template selection and the in-chat draft come only after the gate.